"Working at the frontier: How Thomson Reuters builds AI for high-stakes professional work" is an Anthropic article published on claude.com and dated July 8, 2026. It centers on Joel Hron, CTO at Thomson Reuters, who has spent years putting AI inside products that lawyers and accountants trust. The piece sets out why Hron considers Claude Fable 5 a critical evolution in what is possible with AI for knowledge work. Claude Platform, Claude Enterprise and Claude Code are the products it lists.